Thinking was left at its default in Anthropic's benchmark of 134 repository coding tasks, run on Claude Managed Agents from October 21 to 23, 2026. The evaluation set no thinking option, so thinking was on and the model chose when to use it. Effort is a separate control: Claude Opus 5.5 defaults to `medium`, so the configuration with Claude Opus 5.5 alone at `medium` shows that model at its default effort with default thinking.